**I'm estimating Claude API output spend by averaging the length of the text we show customers. First time doing this, so is that method sound?**

It can undercount. Visible text is only part of the output when the model thinks before answering. If your requests set neither `thinking` nor `effort`, the model's defaults take over, and a Claude model whose default runs thinking adds output tokens that never show up in the reply you measured. Look up what your specific model does when both parameters are omitted, and check again rather than assume, because defaults vary by model and release. If thinking runs, list it as its own output-token line item. Where responses carry it, `usage.output_tokens_details.thinking_tokens` meters that spend directly.